A privacy team with no standard data processing agreement (DPA) will be negotiating from scratch the first time a customer asks for one. That warning, together with an offer to draft the agreement, is what Claude is told to give when a user can't supply a DPA template at setup. A missing reference privacy impact assessment (PIA) is likewise to be flagged as a gap. Both instructions come from the cold-start-interview skill of the privacy-legal plugin in Anthropic's claude-for-legal repository.